Finance has asked Lena, an engineering manager, how much her team's code scanning has cost so far this month and why last Tuesday looked expensive. Claude Security, a beta feature in Claude.ai for Claude Enterprise accounts, reports this for each Project, the group of repositories that serves as its unit of billing. Lena opens the Project's settings and selects Usage, which shows the cost for the month to date and per day. The first figure answers the monthly question, and the daily figures show Tuesday's spend. Scans are charged at direct token cost with no additional platform fee, and costs scale with the size of the repositories and how often they change.